**Worked example: counting approvals for `review-crew / people`**

This example follows the approval check of the pull request review crew, `pr-review-crew` in Anthropic's claude-quickstarts repository, running in enforce mode.

Ana opens a pull request that renames a file out of a critical area. The check first waits, because the number of approvals needed comes from the crew's mark, a check run named `review-crew / mark`, for the current head, and that head has no mark yet. Once it is marked, two approvals are needed: GitHub's list of changed files is read with old names included, and the old name touches a critical area.

Six approvals arrive, and every human reviewer below has write access.

| Reviewer | What happened | Counts? |
| :- | :- | :- |
| Ben | Wrote no commits; latest review approves the current head | Yes |
| Chen | Accepted one of the crew's suggested changes, then approved | No, that is committing |
| Dita | Approved an older head only | No |
| Eli | Approved, then requested changes | No, the approval is taken back |
| A bot | Approved | No, bots never count |
| Farid | Wrote no commits; latest review approves the current head | Yes |

Ben and Farid supply the two approvals. Ana, as the person who opened the pull request, could never count.

The test of who wrote a commit has two limits. It relies on the commit's author and committer as GitHub links them, which lets someone pass as another person, and GitHub lists no more than 250 commits.